`checkpoint`, in the response of `GET /v1/compliance/transparency_log/inclusion`, is a string containing the latest signed checkpoint of your Access Transparency log (beta, Compliance API). A checkpoint is a short signed statement that commits to every log entry so far. This one carries the tree size, and the inclusion proof verifies against it. Beside it, the response repeats the `leaf_index` from your request and sets `type` to `transparency_log_inclusion_proof` every time.